**Since adaptive thinking is always on in Claude Managed Agents, I assumed that every cloud offering Claude gives me that combination. I was going to plan on it for Microsoft Foundry. Is that safe?**

That assumption doesn't hold. Adaptive thinking, Claude's per-request choice of whether and how long to reason, is always on in Managed Agents, but that pairing is listed for only some platforms: the Claude API, Claude Platform on AWS, and Claude Models on Google Cloud (Anthropic managed).

For Microsoft Foundry (hosted on Anthropic), Microsoft Foundry (hosted on Azure) and Claude Models on Google Cloud (Google managed), the availability of adaptive thinking covers the Messages API alone, with no Managed Agents entry. On those three, plan around Messages API requests, and set `thinking` to `{"type": "adaptive"}` on models where it is off by default.